Async tools, context editing and OpenTelemetry export are three `/v1/messages` features of the Claude API rated eligible for zero data retention (Legacy ZDR and the beta EFS ZDR) but not for HIPAA readiness. Context editing uses `context_management` and applies tool use clearing and thinking clearing in real time. For async tools, the rating holds when no message thread is involved. OpenTelemetry spans have the same ZDR eligibility as whichever feature produced them.